Gap-surfacer, the skill that tracks policy gaps in the regulatory-legal plugin of Anthropic's claude-for-legal repository, tells Claude to end with a next-steps decision tree as defined under `## Outputs` in CLAUDE.md. The options are to be customized to what the skill just produced. Five default branches exist (draft the X, escalate, get more facts, watch and wait, something else), described as "a starting point, not a lock-in." The lawyer picks the branch.